`helm show values` and `helm template` are the two preparation commands for the Anthropic Helm chart that deploys MCP tunnels (research preview on Claude Platform). The first writes the defaults of chart version 2.1.0 to `values.yaml` for editing. The second renders the Kubernetes manifests from the edited file into `rendered.yaml`, so they can be reviewed before installation.

```bash
helm show values \
  oci://us-docker.pkg.dev/anthropic-public-registry/charts/mcp-tunnel \
  --version 2.1.0 > values.yaml

helm template mcp-tunnel \
  oci://us-docker.pkg.dev/anthropic-public-registry/charts/mcp-tunnel \
  --version 2.1.0 \
  -n mcp-tunnel \
  -f values.yaml > rendered.yaml
```